**Why does Anthropic retire Claude models at all? Can't the old ones just stay online next to the new ones?**

Anthropic treats deprecation and retirement as a routine part of the Claude model lifecycle. The company has said it would like to keep past models publicly available while it continues to advance the frontier of safety and capabilities. Two things currently stand in the way: the maintenance overhead of supporting older models and constraints on capacity. For those reasons, keeping every earlier Claude model open to the public is not currently possible, and a model you use today can be expected to go through deprecation and then retirement as a normal stage of its life.